Anecdotes often teach more than metrics once an AI pilot ends, in Anthropic's view: the workarounds teams devised when a tool did not quite fit, the friction that showed up in use, and the times users found value nobody expected. A review should also examine what real conditions exposed about infrastructure needs, data quality, integration and system reliability, and work out why certain teams took to the tool while others resisted quietly. Anthropic's Enterprise AI Transformation Guide for Life Sciences calls this review a pilot post-mortem.